**I'm a lawyer who lives in Word. Would Spellbook make me move my contracts into some other app?**

No. Spellbook works through a Microsoft Word add-in, which CEO Scott Stevenson describes as "kind of like Claude Code, but for contracts," a reference to Anthropic's coding tool. Spellbook's agents spot issues, negotiate terms, and revise agreements directly in the document, so lawyers keep their file format, formatting, and habits. Two features sit around the add-in: a drafting tool that retrieves language the team has used before, and a chat that answers questions with citations a lawyer can check.